Where does the object that collects a streamed reply come from? A developer on a gardening-advice chatbot has a working Java stream from Claude and wants the finished message afterwards, but is unsure how to set up the collector and when.

In the Anthropic Java SDK the collector is `MessageAccumulator`, which builds the final message from stream events. An instance comes from the static factory `MessageAccumulator.create()`, called before the stream is opened. Every event then goes to its `accumulate` method:

```java
import com.anthropic.helpers.MessageAccumulator;

MessageAccumulator accumulator = MessageAccumulator.create();
try (StreamResponse<RawMessageStreamEvent> streamResponse = client.messages().createStreaming(params)) {
    streamResponse.stream().forEach(accumulator::accumulate);
}
Message message = accumulator.message();
```

Reading the stream to the end is required, since `message()` throws otherwise. A chatbot streaming through `client.beta().messages()` uses `BetaMessageAccumulator` instead.